**`display_name` on an external key**

`display_name` is an optional body parameter of Create External Key, the beta Claude API endpoint `POST /v1/organizations/external_keys`. It gives the external key config a human-friendly name, such as `prod-us-key`. The string must be at least 1 character and at most 255 characters long. If the request sets no name, the `display_name` field of the returned external key object is null.